**Tool calls made before a streamed handover**

Suppose a Claude API stream contains tool calls, then a refusal, then another model's answer through server-side fallback (beta). What happens to those earlier calls on the next turn depends on their kind. A server tool call that has a result is sent back paired with that result, and one without a result is removed. A client tool call is removed and gets no `tool_result`. In block terms, these rules cover `server_tool_use` and `tool_use` blocks positioned before the last `fallback` block, the handover marker.